Output tokens are the billing category for all of Claude's thinking in the Claude API. Thinking is the work Claude does on a problem before answering, and it is charged whether the response shows it or not. A thinking block with empty text, which is the default, and a block filled by `"display": "summarized"` cost the same. Lowering effort is the adjustment for routine requests that cost too much.